**Where do I import the types for built-in tool results from in `claude_agent_sdk`? I can't find them, and some keys I expected are missing from the results.**

There's nothing to import. The Python Agent SDK doesn't export the input and output schemas of Claude Code's built-in tools as types; the documented schemas only describe the structure you'll see in messages. To get a tool's output, read `UserMessage.tool_use_result`.

Two things help when parsing it. First, the keys are named exactly as Claude Code emits them, such as `agentId` in the `Agent` tool's result. Second, a key documented as `| None` with an "optional" or "present when" comment is left out entirely when it doesn't apply. That explains the missing keys, so check for a key's presence before reading it.